To run RNA-seq, variant calling or ATAC-seq analysis from Claude, a researcher can launch an nf-core bioinformatics pipeline. The data may be stored locally, or it may be public data from GEO/SRA. The ability to start these nf-core pipelines on either kind of input comes from the Bio Research plugin, available in the Claude marketplace.